The attorney brief in the hiring-review skill of Anthropic's employment-legal plugin (anthropics/claude-for-legal) is provided to a non-lawyer user who has not had an attorney review the offer. It covers the candidate, role and jurisdiction; the exempt or non-exempt classification call; restrictive covenant enforceability; jurisdiction-specific requirements; open questions; what could go wrong; and what to ask the attorney. The risks named are misclassification liability, an unenforceable non-compete, a missing required notice and conflicting at-will language. For referrals it points to professional regulators, such as a state bar in the US or the SRA/Bar Standards Board in England & Wales.